**Q: I fixed a bug in a stable helper of the Rust SDK and also added some behavior to `create`. Where else should I look before opening the PR?**

A: Two places, according to the rules the Claude SDKs share, as written in the anthropic-sdk-rust CLAUDE.md. First, stable and beta are parallel copies, covering both the generated types and the hand-written helpers over them. Whenever you change one, check whether its stable or beta twin needs the same change. Second, the ways to create a message are copies too. Behavior added to `create` usually belongs on the streaming, parsing and tool-runner entry points as well.